Claude Managed Agents (beta) supports seven Opus models and four Sonnet models, in addition to models from the Fable, Mythos and Haiku families.

| Family | Supported model IDs |
| --- | --- |
| Opus | `claude-opus-5-6`, `claude-opus-5-5`, `claude-opus-5`, `claude-opus-4-8`, `claude-opus-4-7`, `claude-opus-4-6`, `claude-opus-4-5-20251101` |
| Sonnet | `claude-sonnet-5-6`, `claude-sonnet-5-5`, `claude-sonnet-5`, `claude-sonnet-4-6` |

The model is part of the agent definition, along with the system prompt, tools, MCP servers and skills.